# How to check Claude Code's Bash sandbox on an Ubuntu machine

Claude Code's Bash sandbox restricts what shell commands can reach, and deny paths are the locations that it is told to block. Use these steps when the sandbox reports trouble on Ubuntu.

1. **Look for an AppArmor message.** Ubuntu's AppArmor restricts user namespaces, and that restriction can prevent bubblewrap (the `bwrap` program) from running the sandbox. Claude Code reports this as `Ubuntu's AppArmor restriction on user namespaces stops bubblewrap here`. The messages `bwrap: setting up uid map: Permission denied` and `bwrap: loopback: Failed RTM_NEWADDR: Operation not permitted` are also Bash sandboxing problems, as is `apply-seccomp: write /proc/self/setgroups` on Ubuntu.

2. **Check deny paths that point to another computer.** Claude Code does not enforce them, and it says so with `sandbox deny path on another computer is not enforced` or `Sandbox deny paths on another computer are not enforced`. Until you act, those locations are not blocked by the deny entry.

3. **Run the doctor command from your project folder.** It lists the unenforced paths and shows how to block them.

   ```bash
   cd my-project
   claude doctor
   ```

4. **Weigh the side effect before denying Bash as a workaround.** A permission rule that denies Bash removes the PowerShell tool too. Claude Code flags this with `Denying Bash also turns off the PowerShell tool, so Claude has neither`. If your work needs Claude to run shell commands, a Bash deny rule leaves it with neither tool for that purpose.